Agent view in Claude Code, which Anthropic introduced on May 11, 2026 as one place to manage all sessions, uses the enter key for attaching. Pressing enter attaches the user directly to a session so that they can explore its full transcript. Selecting a session, by contrast, gives a peek at its last turn.